Priya runs customer support for a small scheduling app, and her team keeps its tickets in Gleap. Most of her working day already happens in Claude, and she wants to handle the queue there too. Her worry is that a customer might receive a message she has never read.

The Gleap plugin, listed in the Claude marketplace at claude.com/marketplace/plugins/gleap, fits both needs. It is made for working a Gleap support queue from Claude. It triages the inbox, meaning it sorts out what needs attention, and it drafts grounded replies to tickets. Those replies are sent only after the user approves them, so Priya reads a draft and decides whether it goes out.

To get it, she opens the listing and selects "Add to Claude".